**Approving an entity and approving features**

Anthropic runs a program in which it approves the entity behind a user profile and may also approve any of the program's features. The program is called Enterprise Frontier Safeguards. In the beta User Profiles API, the two kinds of approval are read from separate fields: a `status` of type `BetaUserProfileProgramStatus` covers the entity, and a `features` map of `BetaUserProfileEfsFeature` objects covers the features. Both fields belong to the object that reports a profile's standing in the program:

```
BetaUserProfileEfsProgram object
```